After fixing a bug in one request path, a first-time contributor is ready to submit. A maintainer asks whether she checked the other ways of sending the same request, and she didn't know the logic was repeated.

The CLAUDE.md contributor guide in Anthropic's anthropic-sdk-rust repository warns that much of the hand-written logic exists more than once, for example once for each way to send the same request. A fix to one copy goes to the others in the same PR. The guide adds that sharing the logic through an internal helper beats keeping copies in step.

Two neighboring design rules apply to her future work as well. Something presented as immutable can't be changed by the caller, so code must not hand out a reference that allows it. A helper that makes requests hangs off the resource it belongs to.